Raj automates page generation for a real estate agency. His script saves Claude's entire reply as an `.html` file, so any sentence around the code ends up on the page.

The Claude Cookbook's frontend aesthetics notebook (Python, `claude-sonnet-5-5`) solves this from two sides. Its system prompt requires the HTML to be wrapped in triple backticks with the `html` language identifier and adds, "Our parser depends on this format - do not deviate from it!" A helper then takes the first fenced block from the full reply text, `full_response`:

````python
import re

def extract_html(text):
    pattern = r"```(?:html)?\s*(.*?)\s*```"
    matches = re.findall(pattern, text, re.DOTALL)
    return matches[0] if matches else None

html_content = extract_html(full_response)
if html_content is None:
    raise ValueError("Failed to extract HTML from Claude's response.")
````

When no code block is found, the `ValueError` is raised before the save step, so Raj's script writes no file.